Ravi is debugging a Model Context Protocol (MCP) server whose tools only make sense in sequence: one starts a job, and another fetches the report in the same session. His shell script calls the MCP Inspector with `--cli` for each step, and the reconnection on every invocation keeps getting in the way.

`mcpdo` fits this work because it holds the connection open across many calls. It suits a multi-step flow over one session, a log you watch, or an agent using a server's tools mid-session.

```bash
mcpdo connect my-server
mcpdo @my-server tools/call get_job_report
mcpdo disconnect my-server
```

An `mcpdo` connection runs one call at a time. If Ravi opens a second shell and sends a command to the same connection while a call is running, that command waits its turn.